**My contract is in Google Drive. How do I pull it into a Claude chat?**

Start by enabling the Google Drive integration in Claude. With the integration on, click the (+) button in the chat bar, which lets you browse through your Drive files. Find the contract you want redlined, meaning marked up with proposed changes, and select it. In the same conversation, describe your business context and say which aspects of the agreement concern you, since Claude uses both the document and that background to decide what matters most for your situation.